**Q: Total beginner here. How do I actually get my bank statement and account list in front of Claude so Cowork can reconcile them?**

Setup in Cowork, the workspace in Claude that handles this task, is short:

1. Download Claude Desktop and start a Cowork session.
2. In the chat bar, select **Work in a folder** and choose the folder that holds your financial files. This gives Cowork access to that folder.

If you would rather share specific documents instead of a whole folder, use the **+** button to add individual files, for example your checking account statement export and your chart of accounts. Keep Claude Desktop open during the task, because Claude reaches local files through the app while it is open.